**Q: I assume Windsor.ai for Social Media lets me delete any comment someone leaves on my TikTok videos. Correct?**

Not quite. On TikTok, the delete action in Windsor.ai for Social Media is listed for the account's own comments and replies, meaning what your account itself wrote. The other TikTok actions that this Claude marketplace connector offers are replying to comments, hiding them and unhiding them. If a viewer leaves a comment you don't want shown, hiding it is the listed option, and you can unhide it later. The listing adds that Claude asks you to confirm each change before it runs.